**Q: Claude Tag federated connection fails in a new channel, but our rules don't list individual agents. What else?**

Check that the connection applies to the new channel. That's the place to start when your rule doesn't list exact subjects (the identity-token values that identify agents), and also when the failure reason says that no identity token was issued or that the connection isn't available in this channel. Next, look at whether the channel has guests or is shared, such as a Slack Connect channel, because federated agent access failures there are a separate troubleshooting case. If the connection does apply and Claude still gets a 401 or 403, check whether Claude's requests are arriving with no token; your logs or the error can show that.